Naming your own IAM role with the prefix `anthropic-efs-` gets it refused by an Enterprise Frontier Safeguards customer-owned S3 bucket (beta), since only the setup's own roles with that prefix are allowed. Avoid the string in role names and paths, and check the role that deploys the setup file too. Non-TLS requests are rejected as well, as are permanent deletes of object versions under `slab/`, while Amazon S3 may deliver inventory reports. All of this comes from the bucket policy in the setup file.